**Mute for a week**

**Mute for a week** stops Claude Tag's private suggestions for you. A private suggestion is a card Claude posts in a Slack thread that only one person can see, offering to do something for them. Open the **⋯** menu on a suggestion and select the option; the channel's Configure page opens and suggestions are muted for 7 days in every channel of your organization. Other people continue to receive theirs. Selecting **Unmute** in the "Suggestions muted for you" bar, on any channel's Configure page, ends the mute early.